**Our team already reads the Claude release notes, and my manager thinks that's enough to plan a rollout. Does Anthropic see it the same way?**

No, at least not on its page for the webinar "Claude Rearview Roadmap Review: October 2026." There Anthropic argues that release notes "can't tell you which changes matter for your org." The page says that Claude ships every month across chat, Cowork, Claude Code and the Claude Platform, and it holds that a rollout plan depends on knowing what has changed and what matters the most. This is Anthropic's own argument, made while inviting organizations to that live session on Oct 22, 2026.